Every night, an online furniture catalog sends thousands of product descriptions to Claude in bulk for rewriting, and it keeps a set of skills on the platform. The developer knows that chat messages are encrypted with the company's own key, but he is unsure about stored bulk jobs, stored skill data, and backup copies.

Customer-managed encryption keys (CMEK) on Claude Platform reach all three. Data that the Batch API stores at rest is encrypted with the customer's key, and so is data that the Skills API stores at rest. Backups and snapshots inherit the key, so copies of covered data are under the same customer key. He can record the stored nightly batch data, the stored Skills API data, and their backups as encrypted with his company's key.